On a legal-research site, an agent session is created the moment a visitor opens the assistant panel. The developer's idea is that the container will be warm and the agent already busy by the time the visitor finishes typing. In testing, nothing happens after the create call succeeds.

With Claude Managed Agents, that result is expected. Creating a session does not by itself start any work, and it does not provision the sandbox, the container where the agent's tools run. Without `initial_events`, the session is only registered. The sandbox comes up when the session first needs it.

Early creation therefore doesn't serve as a warm-up. It does resolve the attached resources, so a bad `file_id` or an unreachable repository shows up on that create call. If the developer wants the session seeded at creation instead of just registered, the create call should include `initial_events`.